**"Lifecycle Workflow" in the Zoom plugin for Claude**

"Lifecycle Workflow" is a page in the Electron part of the Meeting SDK skill that ships with the Zoom plugin, a partner-built Claude plugin for planning, building and debugging Zoom integrations. The plugin lives in the anthropics/knowledge-work-plugins GitHub repository, and the file sits at `partner-built/zoom-plugin/skills/meeting-sdk/electron/concepts/lifecycle-workflow.md`. Its content is a recommended runtime sequence of seven steps for Electron Meeting SDK integrations, running from SDK initialization through to leaving the meeting and releasing resources.